Under `limited` networking, an agent in Claude Managed Agents (beta) that declares a Model Context Protocol (MCP) server at `https://api.githubcopilot.com/mcp/` gets a 400 error at session creation if that server's host is absent from the environment's `allowed_hosts`. A developer who wants this host check turned off sets one networking option on the environment to `true`: `allow_mcp_servers` (Java: `allowMcpServers`; PHP: `allowMCPServers`; C#: `AllowMcpServers`; Go: `AllowMCPServers`).